**Decision guide: choosing among four PR Review Toolkit agents**

The PR Review Toolkit plugin in Anthropic's claude-plugins-official repository offers separate agents for separate review concerns. Match your situation to one of the four cases below.

**You have just written or modified code, or you are about to commit or open a pull request (PR).** Choose code-reviewer. It performs a general review against project guidelines, which means checking compliance with CLAUDE.md, spotting style violations, detecting bugs and reporting code quality issues.

**You added documentation, your PR changes comments, or you are reviewing existing comments.** Choose comment-analyzer, whose subject is the accuracy and maintainability of code comments. It compares comments with the actual code, judges whether the documentation is complete, and looks for comment rot, technical debt, and comments that mislead or are out of date. For a PR with comment changes, run it before finalizing.

**You created a PR, you are adding new functionality, or you want to verify that the tests are thorough.** Choose pr-test-analyzer, which examines the quality and completeness of test coverage. Its analysis weighs behavioral coverage against line coverage, finds critical gaps, assesses test quality and resilience, and considers edge cases and error conditions.

**The code works but feels complex, or it has passed code review.** Choose code-simplifier, which also fits right after writing or modifying code. It targets clarity and readability, unnecessary complexity and nesting, redundant code and abstractions, consistency with project standards, and overly compact or clever code. Functionality is preserved while structure and maintainability improve.